The developer of a tabletop game master bot added prompt caching to her Claude API calls, and the code that summarizes long campaigns stopped firing. It adds `input_tokens` and `output_tokens` after each turn, and the total now stays small however long the story runs.

The cause is how usage is reported. With prompt caching, `usage.input_tokens` covers only the tokens that come after the last cache breakpoint, so the sum understates the conversation. To decide when to use on-demand compaction (the beta, header `compact-2026-09-04`, in which Claude returns a summary block that replaces earlier messages), she has to count the two cache fields too. In Python:

```python
usage = response.usage
conversation_tokens = (
    usage.input_tokens
    + usage.cache_read_input_tokens
    + usage.cache_creation_input_tokens
    + usage.output_tokens
)
```

She compares `conversation_tokens` with a limit of her choosing, set below the model's context window, and sends the compaction request once the total passes it.